**How to check configuration when a Zoom Team Chat app works locally but fails in production**

These steps follow the Team Chat troubleshooting guide in the partner-built Zoom plugin (anthropics/knowledge-work-plugins). It names four common causes of "works locally but not in production": unset environment variables, HTTP instead of HTTPS, port binding issues, and loading the wrong `.env` file.

1. Confirm that the variables exist in the production environment.

```bash
echo $ZOOM_CLIENT_ID
echo $ZOOM_CLIENT_SECRET
echo $ZOOM_BOT_JID
```

2. Run a fuller credential check. The guide's `verify-setup.js` treats five variables as required and reports any that are missing:

```javascript
const required = [
  'ZOOM_CLIENT_ID',
  'ZOOM_CLIENT_SECRET',
  'ZOOM_BOT_JID',
  'ZOOM_VERIFICATION_TOKEN',
  'ZOOM_ACCOUNT_ID'
];
```

3. Take the port from the environment with `const PORT = process.env.PORT || 4000;`, and make sure the endpoint is served over HTTPS.

4. Check which `.env` file was actually loaded. An app that keeps per-mode files, such as `project/team-chat-api/.env` and `project/chatbot-api/.env`, must load them explicitly at runtime. Verify the loaded config through a health/config endpoint before debugging OAuth logic.

5. Test token generation separately. The `test-token.js` script calls `getChatbotToken()` from `./utils/auth` and prints only the first 20 characters:

```javascript
const { getChatbotToken } = require('./utils/auth');
const token = await getChatbotToken();
console.log('Token:', token.substring(0, 20) + '...');
```

In the full script, the `await` runs inside an async function with a `try`/`catch` that prints the error message.

6. Log incoming webhooks. Inside the `app.post('/webhook', ...)` handler, print `req.body.event`, `req.body.payload` and `req.headers` to see what Zoom is sending.